**Q: After importing my Claude Desktop zip file on a new machine, some Cowork tasks and Code sessions aren't in the sidebar. Did the export drop them?**

Probably not. In Claude Desktop for Claude for Government, tasks and sessions that you archived on the old computer arrive archived, so the sidebar doesn't show them.

- **Cowork tasks:** where your Cowork tasks are listed, hover over **Recents** in the sidebar, click the filter icon, **Filter and group recents**, and select **Status > Archived**.
- **Code sessions:** in the **Code** tab, hover over the heading above the session list, click the **Group and sort** icon, then **View all**, then **Archived**.

One exception is a Code session that you started without choosing a folder, which doesn't move to the new computer.